A `404` from the installation-setting removal endpoint of the Claude Enterprise Plugins API can mean that there was nothing to remove. `DELETE /v1/organizations/plugins/{plugin_id}/installation_settings/{target}` returns that status for any target without a setting of its own. A group that was never given a setting on the plugin is one such case. The `organization` target is another when the plugin already inherits its marketplace's default, since an inherited value is not the plugin's own setting.